### The `detail` argument of `getContextUsage()` (TypeScript Agent SDK)

`detail` is an optional argument of the TypeScript Agent SDK's `getContextUsage()` method, which reports how a session's context tokens are spread across categories. It chooses how Claude Code counts each category and accepts two values: `'full'`, which is the default, and `'summary'`. The argument requires Agent SDK v0.3.257 or later.

```typescript
// q is the Query object that query() returned
const byDefault = await q.getContextUsage(); // same as 'full'
const summary = await q.getContextUsage({ detail: 'summary' });
```